**Which betas go on the probe's command line**

Only the betas that production requests carry in addition to the binding controls have to be typed when probing preserved thinking, the Claude API check on replayed `thinking` blocks. They are supplied with `--beta <value>`. Where production uses no other beta, nothing is added and the plain command works on the Claude API, because the Python script `drop_block_probe.py` sends `thinking-binding-controls-2026-08-01` on every request by itself.